PitchBook Premium, PitchBook's listing in the Claude marketplace, counts a VC exit predictor tool and a valuation estimates tool among its 23 tools. VC is the abbreviation for venture capital. The two tools have these exact names:

```
pitchbook_get_vc_exit_predictor
pitchbook_get_valuation_estimates
```

Like the rest of the toolset, both carry the `pitchbook_` prefix and are for PitchBook clients.